A help desk technician at an architecture firm suspects that Cowork errors cluster on certain kinds of machines. So far he has emailed each affected colleague to ask about their operating system and processor.

If the firm uses Cowork monitoring, the exported OpenTelemetry events already carry host details. All events include these resource attributes:

* `host.arch`: the host architecture, such as `arm64`
* `os.type`: the operating system type, such as `darwin`
* `os.version`: the operating system version string
* `process.owner`: the operating-system login name

In the telemetry backend, he can group `api_error` events, which Cowork logs when an API request to Claude fails, by `os.type`, `os.version`, or `host.arch`, and read the login name from `process.owner`. Monitoring requires a Team or Enterprise plan and an admin-configured OTLP endpoint. Sessions on a user's computer need Claude desktop app version 1.1.4173 or later.